Two event fields tell a client that activity belongs to a consultation with the guidance model in Claude Managed Agents (beta): `agent_name` on thread lifecycle events and `from_agent_name` on the delivered advice. Both hold a value that an enabled `advisor` setting reserves. As long as the setting stays enabled, putting an agent with that literal name into `workflows.predefined_agents` or `subagents.predefined_agents` is rejected with a 400 validation error, and those lists never accept the advisor either. Amazon Bedrock doesn't support advisors. The value, which also names every consultation thread, is `anthropic.advisor`.